**Bedrock API keys, web fetch and Documents in tool results for Java**

Authorizing against Bedrock with an API key became a supported option in anthropic-sdk-java on 2025-09-10. Two API additions came the same day: tool results could contain Documents, and the web fetch tool identified as `web_fetch_20250910` was supported. The release of Anthropic's Java SDK that carried these three changes was 2.7.0.